"Confirm Runtime Reliability" is step 4 of the WebSockets preflight runbook in the Zoom plugin, a partner-built Claude plugin in the anthropics/knowledge-work-plugins GitHub repository. It makes three recommendations for a Zoom WebSockets service. The service should reconnect with backoff, that is, with a wait between attempts. It should handle heartbeat or ping-pong messages along with connection lifecycle events. Where multiple workers run, it should prevent duplicate consumers.